On Friday afternoon, the developer of a public library's hold-and-renewal chatbot has swapped in `claude-sonnet-5-6` and wants patrons on the new model by Monday. The code compiles, and one sample question got a sensible answer.

For Messages API code moving to Claude Sonnet 5.6 from any starting model, a run in a development environment comes before production traffic switches over. It is the final migration step, and it follows two others. First, the developer tries several effort levels, sets one in `output_config.effort`, and measures the cost, because a level might not produce the same amount of thinking as it does on other models. The default on Claude Sonnet 5.6 is `medium`. Second, the developer reviews the prompts, since instructions written for another model can work differently on Claude Sonnet 5.6. Patron traffic moves only after the development test.